Imagine a job on Claude Platform on AWS that submits batches without trouble but has no permission to archive an agent, rotate a webhook secret or upload a file. That pattern fits a principal holding inference and read grants alone. Such a principal also cannot delete files, mutate workspaces, or manage skills, user profiles, encryption keys or telemetry destinations. Every Claude Managed Agents write action (create, update, archive, delete, process or rotate) is outside its grants. The AWS managed policy with this boundary is `AnthropicInferenceAccess`.